How little of a support ticket can Claude be shown and still route it correctly? Teams for whom minimizing tokens is crucial answer this by testing accuracy with different quantities of context. The level to aim for is 90 percent or higher using nothing more than the title and a short description. This measure of routing under minimal context is prompt efficiency.